A security-training platform uses Claude Fable 5.2 to answer students' questions and wants Claude Opus 4.8 to step in whenever the first model's safety classifiers decline. Refusal fallbacks in the Claude Messages API cover this: after a policy decline, the same request runs again on the named model within one call. The feature is in beta and must be requested, which takes two additions to an ordinary raw HTTP request. One is the header `anthropic-beta: server-side-fallback-2026-07-01`. The other is a `fallbacks` array in the body, holding an object with a `model` name.

```bash
curl -s https://api.anthropic.com/v1/messages \
  -H "Content-Type: application/json" \
  -H "x-api-key: $ANTHROPIC_API_KEY" \
  -H "anthropic-version: 2026-10-21" \
  -H "anthropic-beta: server-side-fallback-2026-07-01" \
  -d '{
    "model": "claude-fable-5-2",
    "max_tokens": 16000,
    "fallbacks": [{"model": "claude-opus-4-8"}],
    "messages": [{"role": "user", "content": "Explain how phishing emails work"}]
  }'
```